**The 15-to-100 guideline for a first eval**

The 15-to-100 guideline is the suggested number of inputs for the first eval of a Claude-powered app. Each end guards against a different failure. Below fifteen, a single flaky case, one whose result varies between runs, is enough to swing the score. Well above a hundred, the app's owner will not actually review every case, and the sign-off on the inputs loses its point. The guideline covers the starting set only, since more cases can be added later.